A tabletop-game companion app has Claude narrate long campaigns. Its Java developer defined a home-made note-keeping tool for plot points and character names, and now wants the platform's own tool for remembering things in its place. She assumed it would be beta and searched the beta package first.

The memory tool is the Claude API feature for this, and in the Java SDK it is non-beta. Its class, `MemoryTool20250818`, comes from `com.anthropic.models.messages`. Adding it to a request takes one call on the `MessageCreateParams` builder:

```java
.addTool(MemoryTool20250818.builder().build())
```

The request goes through `client.messages()`. Two classes share the name `MessageCreateParams`, so the game app imports the one from `com.anthropic.models.messages`, the same package as the tool class.